The Expert Discernment exercise in Claude Academy's AI Fluency Framework Foundations course includes a feedback and refinement step. It comes after you have evaluated three explanations that Claude wrote about a topic you know well. You identify the strongest explanation and tell Claude specifically why it is effective, identify the weakest and give specific feedback on what makes it problematic, and then work with Claude on an improved version that addresses the issues you found.